Seeing the test database get created doesn't yet mean that a self-hosted Claude Managed Agents backup is good. In a Docker Compose backup test, the command drops and creates the second database first and loads the backup afterward, so watch what comes next. Any error means that you fix the cause and rerun the identical command. The sign of a successful load is `DROP DATABASE` and `CREATE DATABASE` in the output with no error after them.